**Q: So my company gets Claude through Microsoft Foundry, our backend is all PHP, and I honestly don't know where to begin. Is it even supported?**

It is. Foundry is one of the platforms that the Anthropic PHP SDK supports, and it has a dedicated class: `Anthropic\Foundry\Client`. To create an instance, call its static constructor `::withCredentials()`.

Watch the namespace when you import it. Several of the SDK's platform classes are also named `Client`, such as `Anthropic\Vertex\Client` and `Anthropic\Bedrock\Client`, and only the one under `Anthropic\Foundry` is for Microsoft Foundry. The SDK itself runs on PHP 8.1.0 or higher. For detailed setup with code examples, Anthropic has a platform setup guide for Microsoft Foundry.